**Q: Is there a way to send a record of what people ask Claude in the Office add-ins, and which tools it ran, to our own systems?**

A: Yes. Configure a custom OpenTelemetry collector, and Claude's Office add-ins route an audit trail to your own infrastructure. The trail includes prompts, tool inputs, tool outputs and document references.

Four configuration keys are involved:

- `otlp_endpoint`
- `otlp_headers`
- `otlp_resource_attributes`
- `otlp_attr_max_chars`

The collector endpoint also has CORS (cross-origin resource sharing) requirements that it needs to meet. This audit trail is separate from the operational telemetry that the add-in sends to Anthropic over `pivot.claude.ai` and `claude.ai/api/`, which covers things like feature usage, performance timings and error rates and does not include prompts or Claude's responses.